An epidemiologist starts a separate chat for each dataset she studies, all on the same Linux server, and wonders whether her usual Python and R packages have to be installed over again in each one.

In Claude Science, the answer depends on the app version and the machine. With Claude desktop app version 19.28495 or later, new chats that run sandboxed code on the same machine connected over SSH share package environments, meaning the sets of installed packages that the code uses. Sandboxed code is code limited in which files and sites it can reach.

There are two exceptions: chats don't share environments if the machine uses Slurm, the cluster job scheduler, or if it uses a network home folder. When SSH chats don't share environments, starting a chat can delete inactive chats' Python and R packages to free disk space, though her work files stay.